**`prompts/00-feasibility.md` (Claude Code Migration Kit)**

`prompts/00-feasibility.md` is the opening prompt of the Claude Code Migration Kit, published in Anthropic's GitHub repository anthropics/code-migration-kit-with-claude-code. It is run before anything else and has Claude survey a codebase, then produce a feasibility report and a verdict on migrating it to another programming language. The prompt has no prerequisites. Two placeholders are filled in before use: `[target language]`, the language being migrated to, and `[kit path]`, the location of the kit whose `README.md` Claude reads first.